Suppose a Python research agent on the Claude API should retain thinking blocks from only its 2 latest assistant turns. Once the prompt passes 50,000 input tokens, it should also drop old tool results and preserve the 5 newest tool uses. Both goals fit in one context editing request (beta): pass the beta header in `betas` and two edits, thinking first, in `context_management` to `client.beta.messages.create`.

```python
edits = [
    {"type": "clear_thinking_20251015", "keep": {"type": "thinking_turns", "value": 2}},
    {
        "type": "clear_tool_uses_20250919",
        "trigger": {"type": "input_tokens", "value": 50000},
        "keep": {"type": "tool_uses", "value": 5},
    },
]

response = client.beta.messages.create(
    model="claude-opus-5-6",
    max_tokens=16000,
    messages=[{"role": "user", "content": "Search for recent developments in AI"}],
    tools=[{"type": "web_search_20250305", "name": "web_search"}],
    betas=["context-management-2025-06-27"],
    context_management={"edits": edits},
)
```